The telemetry keys of the Code Modernization plugin for Claude Code hold integers only. `pv` is the plugin version as major*10000 + minor*100 + patch. `pyv` is the python version as major*100 + minor, so 311 means 3.11. `goal` is 0 unknown, 1 understand, 2 uplift, 3 transform or 4 reimagine. `done` adds up a power-of-two value for every step that has left its file, beginning with preflight 1, assess 2 and map 4 and ending with spec 32768.